**Website research in the smb-onboard skill**

Anthropic's Small Business plugin, published in the anthropics/knowledge-work-plugins repository on GitHub, includes an onboarding skill called smb-onboard. During onboarding, Claude learns about a business partly by interviewing its owner. A reference file in the skill, `website-research.md`, describes how Claude should use the owner's website in that process.

The purpose is narrow. Reading the site is meant to replace interview questions that the site already answers. It is not meant to stack a research phase on top of the interview, and onboarding as a whole should still finish in 15–20 minutes.

The fetch is correspondingly small. Claude is told to read the homepage, plus any of five kinds of page that exist and are linked from it: about, services or products, pricing, locations, and contact. Three or four pages in total is enough, and the file states that "this is not a full site crawl."

Among the things Claude extracts from those pages are three basic descriptions of the business. What the business actually sells becomes business context, and it is sharper than a one-line description from the owner alone. Who it sells to, whether consumers, businesses, both, or a specific niche, informs every skill that drafts customer-facing copy. Its service area or locations feed the local-service and retail skills.

None of this is mandatory. The step is a shortcut when a website exists and never a requirement. If the business has no site, or the owner chooses to skip the step, Claude is told to convey that nothing is lost and go directly to the interview, with a line such as:

```
No problem — I'll just ask a few questions instead.
```